**Q: Premier works with a huge number of hospitals and health systems. What does it actually say about using Claude?**

David Zito, President Performance Services at Premier, is quoted on Anthropic's Claude healthcare solutions page saying that Claude handles the complex healthcare workflows Premier's teams face every day, and does so accurately and securely. He points to two groups that benefit: engineers, who are shipping faster, and consultants, who are delivering insights at what he calls unprecedented speed. Zito ties this to Premier's scale: "When you're serving 4,400+ healthcare organizations, that combination of capability and velocity is critical."